**Design note: a Claude Code rate table for a Bedrock deployment**

Our developers run Claude Code on Amazon Bedrock and use Opus 4.6, Sonnet 4.6, and Haiku 5.5. We want reported spend to match our contract, so we deploy `modelPricing` through managed settings.

**Row shape.** The `overrides` field maps each model ID to a rate object with `input`, `output`, `cacheRead`, `cacheWrite5m`, and `cacheWrite1h`. Finance supplies each figure in USD per million tokens, and the accepted range is 0 to 10000.

**One row per model.** We key the Sonnet 4.6 row `claude-sonnet-4-6`. Because that is a built-in model's ID, Claude Code extends the row to all dated snapshot IDs and provider-specific IDs of Sonnet 4.6. Keying by the model's Bedrock, Agent Platform, or Foundry ID would give the same reach, provided it is an ID Claude Code itself uses for the built-in model.

**Application inference profiles.** Opus 4.6 traffic passes through a Bedrock application inference profile, mapped like this:

```json
{
  "modelOverrides": {
    "claude-opus-4-6": "<application inference profile ARN>"
  }
}
```

Once Claude Code has resolved the profile to the model behind it, through this `modelOverrides` map or the `bedrock:GetInferenceProfile` lookup, it prices the profile with that model's row. The Opus 4.6 row is therefore enough.

**Haiku 5.5 long prompts.** Haiku 5.5 has long-prompt rates, which we express by adding a `longPrompt` object to its row. That object carries `abovePromptTokens: 100000` along with its own `input`, `output`, `cacheRead`, `cacheWrite5m`, and `cacheWrite1h`. It requires Claude Code v2.1.334 or later, so the rollout waits until every machine has reached that version.